Marcus writes a newsletter about enterprise technology and is covering a new integration between an AI company's agent product and a chipmaker's sandbox software. He makes a habit of telling readers about financial ties between companies whose products work together, so he checks whether one exists here.

It does, and Anthropic stated it directly. The Claude changelog entry of Sep 28, 2026, "Claude Managed Agents now works with NVIDIA OpenShell," closes with the line: "NVIDIA is an investor in Anthropic."

Marcus can report the integration and the disclosure together, attributing both to Anthropic's changelog. The entry announced that NVIDIA OpenShell can serve as the runtime for self-hosted sandboxes in Claude Managed Agents, in public beta, controlling what an agent can access and do. The same entry disclosed that NVIDIA, whose OpenShell software is involved, is an investor in Anthropic.